The nCino MCP gives Claude the ability to inspect the configuration of an nCino environment. Its Claude marketplace listing names six examples of what can be inspected: Apex classes, flows, FlexiPages, validation rules, feature flags and system properties. An administrator asks about these items in conversation, and Claude examines them through the connector, which is built on the Model Context Protocol (MCP).